A sales operations developer wants to show a rep's Zoom calls with join links, then open one call to see who hosted it and when each attendee came and left.

The Zoom GraphQL API (Beta) reference in the partner-built Zoom plugin, from Anthropic's knowledge-work-plugins repository, lists a user's meetings by nesting `meetings(first: 50)` under `user(id: $userId)`:

```graphql
query ListMeetings($userId: ID!) {
  user(id: $userId) {
    meetings(first: 50) {
      edges {
        node { id topic type startTime duration timezone joinUrl }
      }
    }
  }
}
```

For the second view, a single `meeting(id: $meetingId)` query returns the meeting's details, its `host` and its `participants` in one request, since GraphQL fetches multiple resources together:

```graphql
query GetMeetingDetails($meetingId: ID!) {
  meeting(id: $meetingId) {
    id topic type startTime duration
    host { id firstName lastName email }
    participants {
      edges {
        node { id name email joinTime leaveTime }
      }
    }
  }
}
```